**Forced tool use: availability and the wait tool**

Forced tool use obliges Claude to respond with a tool call. In Messages API requests with async tools it is supported, but only where both the model and the thinking setting permit forcing. One outcome deserves handling in code: the forced choice can land on the wait tool, the tool declared in `tools` for waiting on async calls, rather than on one of the application's own tools.